A product manager at a software startup has a strategy memo: a free tier brings sign-ups, sign-ups bring team invitations, and invitations bring paid plans. Everyone nodded at it, and nobody has challenged a single step.

She can borrow a prompt phrasing from nonprofit work. When program staff ask Claude in chat to draw a theory of change (a causal chain from inputs to impact), adding "where are the weak links" is what yields clickable arrows with assumptions under them instead of a static diagram. The phrasing isn't limited to nonprofits. It works on any chain of cause and effect, including a policy argument, a product strategy, or anything whose steps sound right but haven't been pushed on. She describes the strategy's steps to Claude, asks to see the chain, and closes with "Where are the weak links?"